**Q: File format for mcp-builder evals?**

XML. Anthropic's mcp-builder skill has Claude write the evaluation for an MCP (Model Context Protocol) server as an XML file whose root element is `evaluation`. Inside it are `qa_pair` elements, and each `qa_pair` holds one `question` element and one `answer` element. The skill's own example looks like this:

```xml
<evaluation>
  <qa_pair>
    <question>Find discussions about AI model launches with animal codenames. One model needed a specific safety designation that uses the format ASL-X. What number X was being determined for the model named after a spotted wild cat?</question>
    <answer>3</answer>
  </qa_pair>
<!-- More qa_pairs... -->
</evaluation>
```

The skill calls for 10 questions in Phase 4 (Create Evaluations), and the comment marks where the further pairs go.